**Code review: an External Storage inventory script for Claude Platform on AWS**

The change under review lists an organization's External Storage through the beta List External Storage endpoint and prints each record's ID, bucket and status. It submitted this request:

```bash
curl https://aws-external-anthropic.$AWS_REGION.api.aws/v1/organizations/external_storage \
    -H 'anthropic-version: 2026-10-21' \
    -H 'anthropic-beta: efs-2026-10-01' \
    -H "Authorization: Bearer $ANTHROPIC_API_KEY"
```

**Authentication.** The host is right for Claude Platform on AWS, but requests there are signed with AWS SigV4 rather than carrying a Bearer API key. Replace the last line with:

```bash
    --aws-sigv4 "aws:amz:$AWS_REGION:aws-external-anthropic" \
    --user "$AWS_ACCESS_KEY_ID:$AWS_SECRET_ACCESS_KEY" \
    -H "x-amz-security-token: $AWS_SESSION_TOKEN" \
    -H "anthropic-workspace-id: $ANTHROPIC_AWS_WORKSPACE_ID"
```

**Parsing.** The script treats `status` as a string and looks for `bucket_name` at the top level of each record. In the endpoint's example response, `status` is an object such as `{"type": "pending_configuration"}`, so the value to print is `status.type`. The bucket is nested in `provider_config`, which for AWS-backed storage shows `type: "aws"` alongside `account_id`, `bucket_name` and `region` (for instance `"111122223333"`, `"acme-safety-retention"` and `"us-east-1"`). The record's own `type` is `"external_storage"`, and its `id` begins with `estrg_`. The example record also carries `created_at`, `updated_at`, `display_name`, `setup_template_version` and a `user_profile_id` beginning with `uprof_`.

**Planned filter.** The author intends to report on selected user profiles next. The `user_profile_ids[]` query parameter does this by returning only storage bound to one of the listed `uprof_...` IDs. It takes 10 entries at most, with duplicates counted, so the script should deduplicate its list first. To include storage that has no user profile bound to it, add an empty entry.